**Can I treat zero spend in the Spend Limits API as proof that a Claude Enterprise member is inactive? I want to auto-lower caps for idle people.**

That's unsafe. The `period_to_date_spend` field, which reports a member's spend so far in the period, can read `"0"` for someone who is actively using Claude. When the spend reading is temporarily unavailable, the API returns `"0"` instead of an error, so the value can mean a missing reading rather than no spend. Treat it as informational.

For spend across a date range grouped by member, use the cost endpoint of the Usage and Cost Analytics API, which requires the `read:analytics` scope. Its cost for recent days can still change, and the last day might be partial.